**Something's broken with our MCP tunnel in Claude Enterprise. How do I tell which part is at fault?**

Run a small set of diagnostic commands on each install of the tunnel stack. Their output narrows the failure to one of three places: the connection, the certificate, or your own MCP server. The checks mostly involve reading logs from two components, the tunnel client (`tunnel-client`) and the proxy (`mcp-proxy`). If you have more than one install, run the commands on every install. For a research preview tunnel in claude.ai, these checks apply only on release 3.0.0 or later.